**I made my repo with `--separate-git-dir`, and I've heard Claude Code's `/ultrareview` just uses an older upload method for those. Still true?**

Not since Claude Code 2.1.285. On macOS and Linux, that release changed `/ultrareview` so that checkouts made with `--separate-git-dir` are refused, where they had previously been uploaded with an older method. The same entry in the 2.1.285 changelog set a minimum git version: uploading a local repository with `/ultrareview` on macOS and Linux requires git 2.31 or newer. If an upload fails on either system, check both conditions, the installed git version and whether the checkout was created with `--separate-git-dir`.